Explore is the sidebar item for plugins, connectors and skills in the new look in Claude, a beta layout for the web and Claude Desktop rolling out gradually on Free, Pro, Max and Ultra plans. It also holds other features included in the user's plan. Scheduled tasks, which are for paid plans, are located at Explore > Scheduled.